Cloud platform size limits for Claude requests sit well below the 128 MB that the first-party Claude API permits for Messages. Amazon Bedrock caps requests at 20 MB, and Claude Models on Google Cloud (Google managed) caps them at 30 MB. Claude Platform on AWS, Claude Models on Google Cloud (Anthropic managed), and Microsoft Foundry each support Messages and Token Counting requests of up to 32 MB. Check the platform's own documentation for current values before relying on these figures.